**Seeing how much of a Claude apps gateway spend limit is used**

A reading such as "$271.40 / $500.00 spent this month" tells a Claude Code user how much of a Claude apps gateway spend limit is gone. Dollar figures like this arrived on September 28, 2026 with version 2.1.284, on the condition that the gateway was running that version or a newer one. They showed up in the `/usage` command and the status line, whose `rate_limits.spend_limit` was extended with `used_usd`, `limit_usd` and `period`.